Two things need to line up for a call to Claude in Microsoft Foundry: the name in the request and the deployment behind it. On the request side, `model` (or `Model` in C# and Go) should contain the deployment name. On the Azure side, the Foundry portal should show that deployment as existing and correctly configured. Verifying both is the fix for the error `Invalid model parameter`.